Asked which of three strikers to start, Claude answers a fantasy-football advisor with three stat lookups in one reply. The first draft of the Go backend adds a separate message to the conversation after each lookup finishes.

A manual tool-use loop with the Claude Go SDK returns them together. Gather all tool results from one assistant turn in a `[]anthropic.ContentBlockParamUnion`, then send them in a single user message. `anthropic.NewUserMessage` is variadic, so the whole slice is passed with `...`.

```go
toolResults := []anthropic.ContentBlockParamUnion{}
for _, block := range resp.Content {
    switch variant := block.AsAny().(type) {
    case anthropic.ToolUseBlock:
        result := lookupStats(variant.JSON.Input.Raw()) // the app's own function
        toolResults = append(toolResults,
            anthropic.NewToolResultBlock(block.ID, result, false))
    }
}
if len(toolResults) == 0 {
    break
}
messages = append(messages, anthropic.NewUserMessage(toolResults...))
```

This code runs inside the outer `for` loop, after confirming that `resp.StopReason` is `anthropic.StopReasonToolUse`. The next Messages API request carries all three results.